**I spotted `access.public_client` in our Claude apps gateway audit log. Did the gateway block someone from outside?**

It blocked nothing; the request was served normally. The `access.public_client` event is a warning that your Claude apps gateway may be reachable from the public internet.

It fires when a request arrives from a public address while `access_control.allow_cidrs` is empty, and it carries that client's IP. Only the first such request per gateway process is recorded, so a single event doesn't mean there was only one such request. The gateway is meant to be kept off the internet and inside your network.